Greg teaches an evening course on web development and wants to show students an error going from a crash report to a proposed fix. He needs a small program that is already broken and already reports its errors, so that no real product is involved.

The Sentry autofix quickstart for Claude Managed Agents ships one in its `demo-app/` directory. It is a buggy checkout service, a small Express app with a real bug: any cart without a coupon code returns a 500. The service is instrumented with `@sentry/node`.

That gives Greg something to try the fixer on. In the quickstart's flow, a new Sentry error leads to a Managed Agents session that reads the stack trace, reproduces the bug with a failing test, fixes it and opens a pull request for a person to review and merge.